**How do I authenticate a vault lookup on Google Cloud?**

*First time using Claude through Google Cloud, the Anthropic managed option. To read a Managed Agents vault, is my Anthropic API key what goes in the `Authorization` header?*

The header is the same, but Anthropic's Google Cloud (Anthropic managed) example fills it with an access token from `gcloud` rather than `$ANTHROPIC_API_KEY`. The command `gcloud auth application-default print-access-token` prints the token, and the shell substitutes it in as the bearer value:

```bash
curl https://claude.googleapis.com/v1/projects/$ANTHROPIC_GOOGLE_CLOUD_PROJECT/locations/global/workspaces/$ANTHROPIC_GOOGLE_CLOUD_WORKSPACE_ID/invoke/v1/vaults/$VAULT_ID \
    -H 'anthropic-version: 2026-10-21' \
    -H 'anthropic-beta: managed-agents-2026-04-01' \
    -H "Authorization: Bearer $(gcloud auth application-default print-access-token)"
```

Alongside it, this request to the beta Retrieve a Vault endpoint sends `anthropic-version: 2026-10-21` and `anthropic-beta: managed-agents-2026-04-01`.